**Design note: using Claude 3D Builds alongside a CAD program**

Claude 3D Builds (beta; Pro, Max, and Ultra plans) designs physical objects as 3D model artifacts, and it can work on designs that began in computer-aided design (CAD) software. STEP is the format that travels in both directions.

*Bringing a design in.* 3D Builds opens STEP, STL, 3MF, and OBJ files dragged onto an open design. A chat accepts those four plus DXF and SVG as attachments, with the instruction "Open this in a 3D Builds artifact." Other CAD formats won't open, which makes exporting STEP from the CAD program the first step. A STEP file may be as large as 400 MB, although large files are slow.

*Working on it.* "Measure" confirms a distance, while "Section" or "Explode" exposes the interior. To undo a direction that didn't work, click the version number at the top (such as v3), select a version, and click "Restore this version."

*Sending it back.* Click "Share," then "Export." STEP is the choice for reopening the design in another CAD program. The alternatives are STL, which is shape only and suits most 3D programs, and 3MF, which is meant for 3D printing with colors and print settings.

*What the return trip loses or keeps.* An exported STEP file contains shapes without feature history. Scans, sculpted figures, and other meshes can't be exported as STEP at all. Deleting a part may not clear every trace of it, because a STEP export can keep a little of its data. If the deleted part is confidential, share an STL or 3MF file in place of STEP.